`sendToAll`, `send` and `getReceivers` are methods of the chat client (from `client.getChatClient()`) in the Zoom Video SDK for Web. `sendToAll(text)` delivers a message to all participants. `send(text, userId)` delivers a private message to a single user. `getReceivers()` returns the users who can be messaged, and each entry has a `displayName` and a `userId`.

```javascript
await chatClient.sendToAll('Hello everyone!');

const userId = 12345;
await chatClient.send('Hello!', userId);

const receivers = chatClient.getReceivers();
```